**Q: Can a hook stop Claude Code from compacting the conversation?**

It can, as of Claude Code 2.1.105, which added PreCompact hook support. PreCompact is the hook for compaction, and that release gave hooks two ways to block compaction from going ahead. The first is to exit with code 2. The second is to return this JSON:

```json
{"decision":"block"}
```

Either signal is enough, so a hook author can choose between using the exit code and returning the JSON decision.